A backend developer has a free afternoon to learn Claude Managed Agents, Anthropic's hosted runtime for stateful, tool-using agents. She opens the `managed_agents` directory of the anthropics/claude-cookbooks repository, finds a long list of notebooks, and wonders which one to run first.

The guided tutorials have no strict reading order, but `CMA_iterate_fix_failing_tests.ipynb` is the entry-point notebook, because it introduces every API shape that the others build on. Its task is familiar to any programmer: a buggy package has a failing test suite, and the agent works in a do → observe → fix loop until the tests are green.

Along the way she meets the agent, the environment and the session, then file mounts and the streaming event loop. To begin, she sets `ANTHROPIC_API_KEY` in her environment; each notebook installs its own dependencies and prompts for any credentials it needs.